# How to Delete a Memory with curl on the Claude API, With or Without a Content Check

The Claude API's Delete a Memory endpoint (beta) removes one memory from a memory store. You can delete the memory outright, or delete it only when its content hash matches a value you supply.

**1. Set your variables.** Put the store's ID in `MEMORY_STORE_ID`, the memory's ID in `MEMORY_ID`, and your API key in `ANTHROPIC_API_KEY`.

**2. Send an unconditional delete.** A request with no `expected_content_sha256` query parameter removes the memory whatever it currently contains.

```bash
curl https://api.anthropic.com/v1/memory_stores/$MEMORY_STORE_ID/memories/$MEMORY_ID \
    -X DELETE \
    -H 'anthropic-version: 2026-10-21' \
    -H 'anthropic-beta: agent-memory-2026-07-22' \
    -H "Authorization: Bearer $ANTHROPIC_API_KEY"
```

Besides the bearer token, this request sends the version header `anthropic-version: 2026-10-21` and the beta header `anthropic-beta: agent-memory-2026-07-22`.

**3. Or send a conditional delete.** Add the optional `expected_content_sha256` query parameter, written as 64 lowercase hexadecimal characters. Here that value is in the shell variable `EXPECTED_HASH`:

```bash
curl "https://api.anthropic.com/v1/memory_stores/$MEMORY_STORE_ID/memories/$MEMORY_ID?expected_content_sha256=$EXPECTED_HASH" \
    -X DELETE \
    -H 'anthropic-version: 2026-10-21' \
    -H 'anthropic-beta: agent-memory-2026-07-22' \
    -H "Authorization: Bearer $ANTHROPIC_API_KEY"
```

The API compares your value with the memory's current `content_sha256`. If the two are equal, the memory is deleted.

**4. Handle a mismatch.** If the hashes differ, the request fails with HTTP status 409 and nothing is deleted. The memory is still in the store, so you can decide whether to leave it or send a new request.